An engineer at a comic book marketplace searches the cluster for `tunnel-ca` and finds nothing by that name, although she knows that the team supplied its own certificate authority (CA) for Claude's connection to the pricing service.

In a Kubernetes install of an MCP tunnel in Claude Enterprise, a Secret's name changes when a connect token or your own CA is replaced. Before deleting credentials during removal, list the actual names:

```bash
kubectl -n mcp-tunnel get secrets
```

Look for the `mcp-tunnel` Secret and each one created for a token, a CA or a certificate:

| Secret | Contents |
| --- | --- |
| `mcp-tunnel` | CA and server certificate, stored by setup |
| `tunnel-connect` | Connect token |
| `tunnel-setup` | Setup token |
| `tunnel-ca` | Your own CA |
| `tunnel-tls` | Your own server certificate |

She names every Secret she finds in the `kubectl -n mcp-tunnel delete secret` command.